An agent built on Amazon Bedrock with the Claude Managed Agents beta needs a Claude model to use and an IAM role for its sessions to run as. The role is mandatory on Amazon Bedrock and goes in `execution_identity`, which becomes `executionIdentity` in the Java and PHP SDKs and `ExecutionIdentity` in the C# and Go SDKs. The model is given as an inference profile ID such as `us.anthropic.claude-sonnet-5-5` (a US region ID), placed in `model`, or `Model` for C# and Go. Both values are set at the time the agent is created.